Claude Opus 4.6 sometimes thinks extensively, which can inflate thinking tokens and slow responses. Lowering the `effort` setting reduces overall thinking and token usage. Explicit instructions that constrain its reasoning are the other option, for example:

```text
When you're deciding how to approach a problem, choose an approach and commit to it.
Avoid revisiting decisions unless you encounter new information that directly
contradicts your reasoning. If you're weighing two approaches, pick one and see it
through. You can always course-correct later if the chosen approach fails.
```